Picking between Claude's standard agent tools and Slack's tools felt like a forced choice to the developer of a wedding-planning assistant. He had written his Go code as though an agent accepted just one kind of tool, and he planned to relay Slack messages by hand.

A single agent in Claude Managed Agents can hold both. In the Go SDK, the `Tools` field of `anthropic.BetaAgentNewParams` is a slice of `anthropic.BetaAgentNewParamsToolUnion`, a union type in which each element selects a variant. One element sets `OfAgentToolset20260401` for the agent toolset, which includes web fetch and web search. Another sets `OfMCPToolset` for the tools of an MCP server, a service the agent declares by URL:

```go
Tools: []anthropic.BetaAgentNewParamsToolUnion{
    {OfAgentToolset20260401: &anthropic.BetaManagedAgentsAgentToolset20260401Params{}},
    {OfMCPToolset: &anthropic.BetaManagedAgentsMCPToolsetParams{MCPServerName: "slack"}},
},
```

The name `"slack"` matches an entry in `MCPServers` within the same `client.Beta.Agents.New` call.